Once a month, someone at a hotel group takes screenshots of the connectors set up in claude.ai and of the ones staff have asked for, then pastes them into a slide deck. A developer wants to generate those slides from data and already holds a Compliance Access Key for the Claude Enterprise organization.

Connectors and members' requests for them are served by the Connectors API. It is part of the Admin API and not of the Compliance API, but the key can call its read endpoints directly, provided the Compliance API is on and the key has `read:compliance_org_data`. The API is in beta for Claude Enterprise organizations, and organizations with HIPAA readiness enabled can't use it. Each request needs the beta header:

```bash
curl --fail-with-body -sS \
  "https://api.anthropic.com/v1/organizations/connectors" \
  -H "x-api-key: $ANTHROPIC_COMPLIANCE_ACCESS_KEY" \
  -H "anthropic-version: 2026-10-21" \
  -H "anthropic-beta: ce-connectors-2026-09-16"
```